A maintainer inherits an invoice-sorting agent whose previous owner hard-coded where Claude Code lives on disk. On her laptop the program finds a file at that location and fails to launch it, and nobody remembers why the location was fixed in the first place.

The Claude Agent SDK doesn't require that setting. A custom path to the Claude Code CLI, the command-line program that the SDK launches, is set with `cli_path` in Python's `ClaudeAgentOptions` or with `pathToClaudeCodeExecutable` in TypeScript. If the custom path isn't needed, she can remove the option. The SDK then finds a CLI on its own, preferring its bundled copy.

If the project does need that particular path, the option stays. She then confirms that it points at the `claude` executable itself and that the file has execute permission.